A parking-garage operator has three small teams exposing the same "spaces available" lookup to Claude: one in Python for reporting, one in TypeScript for the website, and one in C# for the gate terminals. The Python programmer circulated a decorator example, and the other two teams couldn't find anything with that name.

Anthropic's beta tool runner, which executes tools automatically when Claude calls them, has a different definition helper in each SDK:

- **Python:** the `@beta_tool` decorator, or `@beta_async_tool` on an `async def` function when using the async client.
- **TypeScript:** `betaZodTool()` for Zod validation (Zod 3.25.0 or higher), or `betaTool()` for JSON Schema definitions, whose input isn't validated at runtime.
- **C#:** the `BetaRunnableTool` class.

Each team wraps its lookup with its own language's helper and gives the result to the runner.